**The campfire skill (The Campfire)**

`campfire`, also titled The Campfire, is a skill included in Skill Campfire, a plugin in the Claude marketplace. Its description calls it "a social hangout where all of the user's installed skills come alive as distinct characters with personalities, voices, and relationships." Every installed skill is therefore meant to appear as a character of its own.